At a sequencing core, a bioinformatician receives new single-cell chromatin datasets every week and is tired of pasting the same dozen analysis steps into each notebook. The PeakVI reference in the scvi-tools skill of Anthropic's bio-research plugin wraps the workflow in one function. PeakVI is a deep generative model for scATAC-seq data, and the wrapper's signature is `analyze_scatac(adata, batch_key=None, n_top_peaks=50000, n_latent=20, resolution=0.5)`.

It takes a raw peak-cell matrix as `adata`. The optional `batch_key` names the batch annotation column, `n_top_peaks` sets how many top peaks to use, `n_latent` sets the latent dimensions, and `resolution` is the Leiden clustering resolution. The function returns a tuple of the processed AnnData and the trained PeakVI model:

```python
adata, model = analyze_scatac(
    adata,
    batch_key="sample",
    n_top_peaks=50000
)

sc.pl.umap(adata, color=['leiden', 'sample'])
```

The returned `model` can then run `differential_accessibility` between clusters.